**Groups and group members need different permissions**

Listing the groups in a Claude Enterprise organization and listing the people inside those groups are authorized separately in the Claude Compliance API. The group-member endpoint, like the user endpoint and the beta user-preference endpoint, needs `read:compliance_user_data` on the Compliance Access Key. Organizations, roles, groups, and effective settings fall under `read:compliance_org_data`. Anyone provisioning a key to enumerate a directory should select the two scopes together at creation.